**Q: Salesforce Headless 360 MCP Server: release status? Docs link?**

Its status is Beta. The Claude marketplace listing states that the Salesforce Headless 360 MCP Server is a Beta Service, and the plugin appears there under the title "Salesforce - Beta."

For more detail, the listing points readers to the developer documentation on developer.salesforce.com, at this address: https://developer.salesforce.com/docs/platform/hosted-mcp-servers/guide/headless-360-mcp.html

The server is the one that, according to the listing, lets teams securely access Customer 360 data and Salesforce capabilities from within the chat while honoring Salesforce security, permissions and governance.